**Q: I'm pretty new to Claude Code. If I close my terminal tonight and pick the conversation back up tomorrow, does Claude get a fresh system prompt or the old one?**

It gets the old one, by default. Claude Code records the system prompt on a conversation's first request, and each request after that reuses the recording until the conversation is compacted. Coming back doesn't reset it, whichever way you return:

```bash
claude --continue
claude --resume auth-refactor
```

The first command reopens the most recent conversation in the current directory, and the second reopens a session by ID or name. Both keep the recorded prompt. This applies only while recording is on: `--system-prompt-snapshot off` rebuilds the prompt on each request, and bare mode (`--bare`) outside cloud sessions leaves recording off unless you pass `--system-prompt-snapshot on`.